**`repository_renamed` (Claude Tag API)**

`repository_renamed` tells you that an entry added to a Bundle's repository list is a repository's former name. The Claude Tag API (in beta, for Claude Enterprise organizations only) returns it with status `400` and this message:

```text
an entry is a repository's former name; `details.current_names` gives the entry to send
```

Take the name from `error.details.current_names`, put it in place of the old entry, and send the list again.